A solutions consultant named Marcus has an hour to prototype an agent for a client and wants to know which abilities he can switch on without writing any. He is working in a breakout of the Agent SDK workshop (anthropics/agent-sdk-workshop), where a Python `config.py` chooses the agent's tools by category, meaning a named group of related tools.

There are six categories to pick from: `schedule` for calendars and email drafts, `knowledge` for internal docs, `support` for customers and tickets, `ops` for services, alerts and runbooks, `code` for exploring files, and `memory` for saving and listing memories. Marcus names the ones his prototype needs in the `TOOL_CATEGORIES` list:

```python
TOOL_CATEGORIES = ["schedule", "knowledge", "memory"]
```

All six are available in every breakout's `config.py`, so his choice of breakout does not limit the menu.